In Anthropic's `k12-check-for-understanding` skill, the teacher notes for each item include a part on what to look for across responses. Claude writes two or three sentences on whether a shared pattern points to one prior-grade gap that several students can all be routed to, or whether there are scattered on-grade confusions that each need different handling. The skill adds a warning about the response rows: "If two rows route alike, the data isn't working."